At a recruiting agency, an engineer wants the applicant tracker to set up a video interview as soon as a candidate picks a slot. He needs to know which address to call and what to send.

According to the rest-api skill of the Zoom plugin, a partner-built Claude plugin in anthropics/knowledge-work-plugins, a meeting is created with `POST https://api.zoom.us/v2/users/me/meetings`. The JSON body has top-level fields such as `topic` and `type`, while options like the waiting room sit inside a nested `settings` object. The skill's Node.js example passes this body to its `createMeeting` helper:

```javascript
const meetingData = {
  topic: 'Team Standup',
  type: 2,  // Scheduled
  start_time: '2025-03-15T14:00:00Z',
  duration: 30,
  settings: {
    join_before_host: false,
    waiting_room: true
  }
};
```

The helper serializes the object with `JSON.stringify`, sends it with a bearer token, and returns the parsed JSON response.